**True or false: Workload Identity Federation with Anthropic's Terraform provider**

On the Claude API, a federation issuer describes who signs a workload's identity tokens, and a federation rule says which of those tokens can act as a service account. Test five claims about them.

**1. "Trusting my CI vendor's issuer means only my jobs get in."** False. A hosted CI service's issuer serves many customers. A rule that doesn't name your organization, project or repository on that platform would take tokens from every one of them. On GitHub Actions, the claim that identifies your repository is `repository_id`.

**2. "The API always blocks a rule that broad."** False. The rejection applies to certain shared issuers, such as GitHub Actions and GitLab.com. With any other issuer, scope the rule yourself and don't rely on the check.

**3. "A `subject_prefix` without a trailing `*` must equal the whole subject."** True, despite the field's name. It suits issuers that always write the subject in one format, and the value should name your organization or project and the branch or environment.

**4. "Pasting signing keys into `jwks` is the recommended setup."** False. Inline keys in the issuer's `jwks` attribute rotate only with a change to the Terraform configuration. Let the issuer locate its keys through OIDC discovery.

**5. "A rule granting `org:admin` can be created through the API."** False. Through the API, `oauth_scope` is limited to `workspace:developer` or `workspace:inference`. The Claude Console is where you manage rules with any other scope, including `org:admin`.